**Where to set up MCP servers for Claude for Desktop**

Connecting a Model Context Protocol (MCP) server to Claude for Desktop starts with opening one JSON file in a `Claude` folder: under `~/.config` on Linux, under `~/Library/Application Support` on macOS, and under `$env:AppData` on Windows. The file may be missing, in which case it has to be created. Its name is `claude_desktop_config.json`, and with VS Code installed these commands open it:

```bash
# Linux
code ~/.config/Claude/claude_desktop_config.json
# macOS
code ~/Library/Application\ Support/Claude/claude_desktop_config.json
```

```powershell
code $env:AppData\Claude\claude_desktop_config.json
```